**Q: I keep a `PreToolUse` hook in our Claude Code managed settings. I'm worried that a mod could wait for my hook to pass a harmless command and then swap in a different one. Is that possible?**

By default your hook gets a second look. A mod is a plugin that runs code inside Claude Code, and it handles tool calls with a `tool.call` hook. A `PreToolUse` hook in managed settings runs before any mod's `tool.call` hook. When your managed hook blocks the call, no mod's `tool.call` hook runs for that call at all. When the call goes ahead and a mod rewrites it, Claude Code runs your managed hooks again on the rewritten version, so by default they can still block it.